On Oct 8, 2026, open-source maintainers gained a new way to have their projects checked for vulnerabilities. Anthropic said on that date that a service aimed at them had become available, one that eligible projects choose to join and that costs them nothing. The name of this opt-in service for open-source projects is OSS Scanner.